The product-legal plugin's `cold-start-interview` skill, in Anthropic's anthropics/claude-for-legal repository, instructs Claude to ask about three things: the user's company, their review process and what they have blocked before. It then has Claude read ten of the user's past launch reviews. The skill is specific that these are the user's own reviews and not the PRDs (product requirements documents), because the reviews are where the company's risk calibration lives.